**Q: Bug report, maybe? Notion server is hooked up, but Claude explained a Notion concept without touching it.**

That's expected behavior. With the MCP connector (beta) in the Claude Messages API, a supported model such as `claude-opus-5-6` does not call a Model Context Protocol (MCP) tool for general knowledge questions about the connected service. Compare two prompts with a Notion server attached. "How do Notion databases work?" is about the product in general, so Claude answers it directly. "What's in my Projects database?" asks about the user's own content, and that triggers the tool. To see the server in use, ask a question of the second kind.